A paralegal supporting a manufacturer's legal team is asked to explain, at a staff meeting, how the new tool gets from a rule's text to a list of documents someone has to edit. She wants the steps in order.

For the policy-diff skill in the regulatory-legal plugin of Anthropic's claude-for-legal repository, the steps start with one file. The skill tells Claude to load the policy library index, which records policies, their locations and their owners, from this path:

```
~/.claude/plugins/config/claude-for-legal/regulatory-legal/CLAUDE.md
```

Claude is then to extract the requirements from the regulation and match each one to the indexed policies. The output is a gap analysis organized per requirement, which says which policy needs updating. Because the matching runs against the index, that file is the starting point for her explanation.